**I've got an Admin API key. That should be enough to list our federation issuers, since it's an organization-level call, right?**

No. The List Federation Issuers endpoint of the Claude API, `GET /v1/organizations/federation_issuers`, does not accept Admin API keys. It requires an OAuth access token that carries the `org:admin` scope.

You can get such a token in two ways: log in with `ant auth login --scope org:admin`, or obtain one through a workload identity federation rule. Send that token in the `Authorization: Bearer` header in place of your Admin API key, and the endpoint returns the federation issuers in your organization.